The Prisma MCP integration, a Claude Code plugin for Postgres database management over the Model Context Protocol, makes security and compliance claims in its marketplace listing. The listing says that the integration supports enterprise-grade security with OAuth. It further states that the integration is compliant with GDPR, HIPAA, ISO 27001 and SOC 2.